The user profile list on Claude Platform is the tool for tracking enforcement changes over time. A user profile represents one end customer, and an enforcement action is a restriction or ban that Anthropic places on it. No webhook event is sent by Anthropic when an action opens or ends, so request the list at regular intervals and compare each profile's `enforcement_status` and `enforcement_actions` with the values from your previous check. Once an action ends, it drops off `enforcement_actions`. If you need a history, save the actions as you read them.